**`store.max_connections` in the Claude apps gateway**

`store.max_connections` sets the size of the Postgres connection pool on each replica (running copy) of the Claude apps gateway. A replica opens up to that many connections, and the default is five. Because the limit applies per replica, the total depends on how many run. Keep this relation true:

```text
replicas × store.max_connections ≤ connections the database has left for the gateway
```